**Request and display settings as latency levers**

Request and display settings are one of the three kinds of latency lever on the Claude API. The group consists of prompt caching, streaming and thinking display. Their aim is to shorten the wait, or at least the part of the wait that anyone sees, without changing what the model can do. Of the three kinds, this is the one tested first by default, ahead of loop and output changes and ahead of tradeoffs such as fast mode or model choice.